Building a dashboard of sandbox network activity, a data engineer plans to read host, binary and verdict from separate keys on each log line. Every key lookup comes back empty.

That matches what the openshell-policy project in anthropics/claude-quickstarts found on NVIDIA OpenShell 0.1.2. Calling `WatchSandbox` or `GetSandboxLogs` for a sandbox with network activity returned OCSF events, OpenShell's audit events, as `SandboxLogLine`s with `level: "OCSF"` and only shorthand text in `message`, for example:

```
NET:OPEN [INFO] ALLOWED /usr/bin/curl(0) -> example.com:443 [policy:r engine:opa]
```

The `fields` map, documented as "structured key-value fields from the tracing event", was empty on every line. On that version the details have to be parsed from `message`. The project expected the structured data in `fields` or a dedicated field.